**A ticket that says "just turn it on"**

At a regional internet provider, a backlog ticket reads: "Turn on Claude Mythos 5 for the botnet traffic investigator, one hour." Devon picks it up and finds that editing the code doesn't settle who is allowed to use the model.

Access to Claude Mythos 5 comes through verification. Anthropic runs verification programs, and an organization requests access by applying to whichever program covers its use case. The Cyber Verification Program is one of them, described at https://support.claude.com/articles/14604842. An organization that has not been verified cannot use Claude Mythos 5.

Devon rewrites the ticket as two steps. First, the company identifies the program that matches its defensive work and applies. Second, once it is verified, the investigator's model setting changes to `claude-mythos-5` on the Claude API. The second step is blocked until the first is complete.